**Q: Does the Claude apps gateway have anything built in for blocking IP ranges, oversized requests, slow providers, or repeated sign-in attempts?**

Yes, a group of four optional sections in the Claude apps gateway's `gateway.yaml` addresses these: `access_control`, `limits`, `timeouts` and `rate_limits`. Together they cover IP allow and deny rules, caps on request size, the upstream time-to-first-byte, and per-IP limits on sign-in. None of the four is mandatory, and one that you leave out takes its defaults. If a proxy sits in front of the gateway, look at `listen.trusted_proxies` too: when it is set, the gateway records the real client IP for per-IP rate limiting and audit.